Once the AWS account is ready, Anthropic still needs a registered issuer, a service account, and a federation rule before the workload can use Workload Identity Federation (WIF) with the Claude API. One route sends those values to the Admin API. The guided route creates all three: visit `platform.claude.com/keys/workload-identity`, click **Connect workload**, and choose the **AWS** tile. That address is the Workload identity page of the Claude Console.